Anthropic-managed seats appear differently from what an Organization Owner might expect in the Breakdown tab of Claude for Government. The tab, a beta view announced on Dec 17, 2026, reports usage and estimated spend by member, product, and model. For Anthropic-managed seats, however, it shows usage but no spend figure.